The `/brief` skill in Anthropic's legal plugin gives Claude an instruction about timing for its incident mode: "Speed matters. Produce the brief quickly with available information rather than waiting for complete information". Incident briefs are meant for developing situations that require immediate legal attention, such as data breaches, litigation threats, regulatory inquiries and IP disputes, and Claude is told to work from what it can find at that moment.